**Worked example: one MCP server, three clients**

A TypeScript server for the Model Context Protocol (MCP) offers tools with UI enhancements. This example traces its behavior under SEP-2133, the proposal for optional MCP extensions created 2025-01-21 (status Final, preserved as the accepted design).

**Client A** sends an `initialize` request whose `params` include `"protocolVersion": "2025-06-18"` and these `capabilities`, with the extension listed next to the core `roots` capability:

```json
{
  "roots": { "listChanged": true },
  "extensions": {
    "io.modelcontextprotocol/ui": {
      "mimeTypes": ["text/html;profile=mcp-app"]
    }
  }
}
```

Servers SHOULD inspect what the client declared before they offer extension-specific features, so this one runs the check that SEP-2133 gives:

```typescript
const hasUISupport = clientCapabilities?.extensions?.[
  "io.modelcontextprotocol/ui"
]?.mimeTypes?.includes("text/html;profile=mcp-app");
```

The identifier is present and the MIME type is in the list, so `hasUISupport` is true and the server registers its tools with UI features.

**Client B** declares only `roots`. The optional chaining stops at the missing `extensions` field, the check does not pass, and the server registers its text-only fallback. This matches the expectation that a server with UI-enhanced tools still returns meaningful text to clients that have no UI extension.

**Client C** lists `io.modelcontextprotocol/ui` but its `mimeTypes` array does not contain `text/html;profile=mcp-app`. The check tests the setting as well as the identifier, so this client also gets the text-only tools.

Suppose the server additionally required a specific authentication extension. A client lacking that extension could be treated differently from B and C, because SEP-2133 says such a server MAY reject the connection.